Sunita inherited the device profiles at an engineering consultancy and is deciding which settings are permanent. One of them picks the model that reviews Claude's actions in Auto mode, the mode where Claude decides which actions need approval. She wonders how long it needs to stay.

That setting in Claude Desktop on 3P (third-party) is `autoModeClassifierModel`, a string key available since version 5.11492.0. It names the model that Claude Code's built-in safety check uses until Anthropic ends that check. If it is unset, Claude Code chooses the model.

The key is temporary. Once the built-in check ends, up-to-date versions of the app do not use this model to review actions. Sunita leaves the key in place for now and schedules its removal for the point when two conditions both hold: the built-in check has ended, and everyone has updated the app.